While debugging an integration, a developer may want to see the very first error from the Claude API instead of waiting for the Anthropic PHP SDK to use its two default retries. Turning retries off for every call takes one change at the point where the client is built. Import the options class and set the retry count to zero:

```php
use Anthropic\RequestOptions;

$client = new Client(
    requestOptions: RequestOptions::with(maxRetries: 0),
);
```

The request option doing the work here is `maxRetries`.